# Four mistaken beliefs about programmatic tool calling

Programmatic tool calling lets supported Claude models, such as Claude Opus 5.6, call your tools from code running in a code execution container. It requires code execution tool version `code_execution_20260120` or later. Each belief below is followed by the actual behavior.

**"The model runs again after every tool call."** Inside one code execution it does not. The script proceeds from call to call without the model being re-sampled, which is why multi-tool workflows have lower latency.

**"I have until `expires_at` to return a result."** That timestamp on the paused response is later than the point at which the call times out. The waiting code stops after about 4 minutes. Send each result as early as possible, and consider making slow tools faster.

**"`tool_choice` can name any tool I have defined."** A tool whose `allowed_callers` field lacks `"direct"` cannot be named in `tool_choice`, and the API answers such a request with `invalid_request_error`. There are two remedies. One is to include `"direct"` in that tool's `allowed_callers`. The other is to stop naming the tool in `tool_choice`, so that Claude reaches it from code.

**"Results that skip the context window leave nothing behind."** Tool results from programmatic calls are kept out of Claude's context, but retention is a separate matter. The feature sits on the code execution infrastructure and shares its sandbox containers. Data in those containers, including execution artifacts and outputs, is retained for up to 30 days, and the feature is not eligible for zero data retention.